Jun extracts recipe data for a meal-planning app. He describes the result as a Java class and lets the SDK derive structured output from it. Now he wants to set another output option on the same request without abandoning his class-based approach.

The Anthropic Java SDK has a type for this: `StructuredOutputConfig`, added in version 2.54.0 (2026-08-13). It was introduced for combining `Class<T>` structured outputs with other output options. A `Class<T>` structured output is one whose shape is given by a Java class, such as his recipe class.

He upgrades to 2.54.0 or later and uses `StructuredOutputConfig` on the requests that need both his class and the additional output option. On an earlier version of the Java SDK, the type is not present.